The `processed_at` timestamp is the handle for finding a `user.interrupt` in a Claude Managed Agents session's events during troubleshooting. It is needed because the current implementation may leave an interrupt event's ID empty. Combine the timestamp with the IDs of the events around the interrupt to pin down its position. One kind of interrupt cannot be found this way: if it was sent while the session was paused at its budget cap, the platform never persisted it, and no record exists to look for.